Maya maintains a documentation plugin for Claude Code. Her script needs three values from the top of a markdown configuration file, and her first draft opens the file again for each one.

In the plugin-settings skill of Anthropic's plugin-dev toolkit, the complete parsing example reads the file a single time. When the settings file exists, it pulls out the YAML frontmatter, meaning the fields between the `---` markers, and keeps it in a variable. Each field then comes from that cached text:

```bash
FRONTMATTER=$(sed -n '/^---$/,/^---$/{ /^---$/d; p; }' "$SETTINGS_FILE")
ENABLED=$(echo "$FRONTMATTER" | grep '^enabled:' | sed 's/enabled: *//')
```

The first `sed` prints what lies between the markers and drops the markers themselves. In the second line, `grep` finds the field and `sed` removes its name. This matches the skill's performance advice in `parsing-techniques.md`, which says not to re-parse the file for each field.